# What a Session File Listing Tells You, and What It Doesn't

An agent in Claude Managed Agents (beta) delivers its work by writing files to `/mnt/session/outputs/` during a session, which is one run of the agent. The Python SDK exposes those files through a listing that is scoped to the session:

```python
files = client.beta.files.list(
    scope_id=session.id,
    betas=["managed-agents-2026-04-01"],
)
```

Here `client` is an `anthropic.Anthropic()` instance. Every entry in `files.data` carries fields that deserve different levels of trust.

**`downloadable`** separates results from inputs. Files that the developer mounted into the session share the listing with the agent's outputs, so code fetches an entry only when this field is true.

**`id`** serves twice. It is the argument to `client.beta.files.download`, and it is also the right name for the local copy.

**`filename`** is untrusted. Showing it in a log line helps a human reader, but it must never become part of a path.

Applied to the listing above, those rules produce this loop:

```python
import os

out_dir = os.path.join("session_files", session.id)
os.makedirs(out_dir, exist_ok=True)

for f in files.data:
    if f.downloadable:
        out_path = os.path.join(out_dir, f.id)
        client.beta.files.download(f.id).write_to_file(out_path)
        print(f"{f.filename} -> {out_path}")
```

The object that `download` returns has a `write_to_file` method, which performs the save to local disk. Each session gets its own folder under `session_files`, and `exist_ok=True` lets the code run again when that folder is already there.

An empty listing is also less conclusive than it looks. Output files are indexed about 1 to 3 seconds after the `session.status_idle` event, so a call made right at that moment may return nothing. Repeating `files.list` once or twice covers this gap.